Marco maintains Terraform for a news summarizer that spans two Claude API organizations. He runs `ant auth login --profile research` to sign in to the second one, and his next run fails with an error before any plan appears.

The cause is how the Anthropic Terraform provider finds credentials. His first block sets no `profile`:

```hcl
provider "anthropic" {
  organization_id = var.organization_id
}
```

Each login makes its profile the active one, so this block has also picked up the research profile. Only an environment variable that comes earlier in the provider's credential lookup order would have overridden it. The research profile belongs to a different organization than the block's `organization_id`, so the provider stops before any plan or apply.

The fix is to switch the active profile back:

```sh
ant profile activate default
```

An aliased block with `profile = "research"` continues to use the research profile.